Two engineers at a weather-analytics firm write an alert guide for their forecast-charting agent and nearly file two errors under one remedy. Both errors can appear when a GKE cluster upgrades before self-hosted Claude Managed Agents completes its move from the Agent Sandbox `v1alpha1` API to `v1beta1`, but the causes differ.

The first is `failed to convert object version` in the log of the dispatcher, which hands sandboxes to sessions. No sandbox starts or resumes, because a resource type still records `v1alpha1`. The remedy is fixing the stored versions, which could make every object of a type unreadable.

The second is `helm upgrade` failing with `no matches for kind "SandboxTemplate"`. GKE removed `v1alpha1` before that environment was switched, and the remedy is reinstalling the sandbox chart, once the cluster stops listing `v1alpha1`.